The `workspaces` list of an `anthropic_beta_telemetry_destination`, the Anthropic Terraform provider's OpenTelemetry destination resource, is tracked by Terraform. If a workspace is added to or removed from the list outside Terraform, the change shows in the plan and the apply undoes it. Undoing it can start or stop that workspace's export. When the list is managed outside Terraform, the resource should carry this setting:

```terraform
lifecycle { ignore_changes = [workspaces] }
```